**Q: I run wet-lab experiments and have never touched an AI tool. I assumed Claude Academy's science course was for bioinformaticians who code. Is it too advanced for me?**

No. AI Fluency for Scientists (beta), the Claude Academy course you mean, requires no AI experience. It is also not limited to computational researchers. The course is for working scientists in the life sciences, and it names three kinds: bench, computational and clinical. A wet-lab researcher falls under bench, so you are within the intended audience, alongside a computational biologist or a clinical scientist. You can begin the course as a complete newcomer to AI.